**`incomplete_content`: shape and use**

`incomplete_content` is a response field of Resumable Messages, a Claude Platform beta. After a stop at `max_tokens` or the server timeout, this list shows the unfinished block from its beginning. The item's type joins the prefix `incomplete_` to the block's own type, as in `incomplete_text`. A stop that falls between two blocks leaves the list empty. The field is purely informational, so resuming code may ignore it, and its items must not be sent back in `messages`.